# Design note: why the two weather tools differ in a Go MCP server

The weather server built with the Model Context Protocol (MCP) Go SDK exposes two tools over the National Weather Service API at `https://api.weather.gov`. Both return text, but they fetch data and treat empty responses in different ways.

| | `get_forecast` | `get_alerts` |
|---|---|---|
| Input | Latitude and longitude | Two-letter US state code, uppercased by the handler |
| Requests | Two | One |
| First path | `/points/{latitude},{longitude}` | `/alerts/active/area/{state}` |
| Items returned | Up to the next 5 periods | Every alert in the response |
| Separator | `\n---\n` | `\n---\n` |

**Request count.** The forecast tool needs a lookup first. Its points request returns a URL in `properties.forecast`, and only a fetch of that URL yields the forecast periods. The alerts tool builds its single address from the state code.

**Missing fields.** Each alert is printed with its event, area, severity, description and instructions. When a field is empty, `cmp.Or` substitutes a fallback:

```go
props := alert.Properties
event := cmp.Or(props.Event, "Unknown")
description := cmp.Or(props.Description, "No description available")
instruction := cmp.Or(props.Instruction, "No specific instructions provided")
```

**Empty responses.** `IsError` is the field on `mcp.CallToolResult` that marks a tool failure. For `get_alerts`, zero alerts is a valid answer: the tool says "No active alerts for this state." and leaves `IsError` unset. A fetch that fails says "Unable to fetch alerts." with `IsError: true`. The forecast tool decides the empty case the other way, returning "No forecast periods available." with `IsError: true`.